A front-end tester wants Claude's browser integration switched on by default, and he types the one-line command from his old notes. Claude Code points him to a settings panel instead of making the change.

Claude Code 2.1.285 altered what this command does:

```
/config chrome=true
```

It used to enable Claude in Chrome, the browser integration, by default. It now directs the user to the /config panel instead, so the tester has to go there. The opposite command kept its effect:

```
/config chrome=false
```

That one still turns Claude in Chrome off when it was on. The two forms are no longer symmetrical as of 2.1.285: the `false` form acts directly, while the `true` form only sends the user to the panel. His notes need updating for the first command alone.